Whether you must halt pending work before starting the server on a restored self-hosted Claude Managed Agents database depends on the release the backup came from. Backups from releases earlier than 0.20.0 let you skip ahead. Those taken on 0.20.0 or newer can carry work that resumes at server startup, so pause scheduled deployments and end unwanted workflow runs while the server is still stopped.